Some Claude Code plugins are loaded in place from their marketplace's folder, and the version actually loaded may not match the listed `version`. On Claude Code v2.1.289 or later, `claude plugin list --json` reports the source directory of such a plugin as `readFromFolder` and the loaded version as `folderVersion`, omitting the latter if the plugin didn't load or declares no version. For other plugins, the directory they load from is in `installPath`, a field that built-in plugins don't have.

```bash
claude plugin list --json
```